Faster development, more satisfied engineers and the capacity to take on projects that used to be difficult are the returns that tend to follow when a company invests in the groundwork for AI coding agents. Getting there from a pilot takes patience and systematic planning. That is Anthropic's view, stated as a tendency rather than a guarantee, in its guide to adopting tools like Claude Code, "How to scale agentic coding across your engineering organization."